While building a trip planner in Go, a developer marks her fare lookup tool as callable from executed code. Reviewing the request, she notices that the tool list holds only her own tool and wonders what else belongs there.

What she has started is programmatic tool calling on the Claude API, set through the `AllowedCallers` field of `anthropic.ToolParam`. A tool that sets this field is declared beside the code execution tool `CodeExecutionTool20260120Param`. In the Anthropic Go SDK, that tool goes into `Tools` as its own union entry:

```go
Tools: []anthropic.ToolUnionParam{
    {OfCodeExecutionTool20260120: &anthropic.CodeExecutionTool20260120Param{}},
    {OfTool: &anthropic.ToolParam{
        Name:           "lookup_fare",
        InputSchema:    anthropic.ToolInputSchemaParam{Properties: map[string]any{"route": map[string]any{"type": "string"}}, Required: []string{"route"}},
        AllowedCallers: []string{"code_execution_20260120"},
    }},
},
```

The struct is passed empty. Its `20260120` suffix matches the one in the `AllowedCallers` string. No beta header is required.